**Public CA, or a CA added to the proxy image**

Two kinds of `https://` MCP server are handled alike by a Claude Enterprise tunnel: one with a certificate from a public certificate authority (CA), and one with a CA that you added to the proxy's image. Both call for this proxy setting:

```yaml
upstream:
  tls:
    include_system_cas: true
```

Any remaining private CA goes into a bundle mounted in the proxy's container, alongside the CAs the bundle already contains, and `upstream.tls.ca_file` is set to that bundle.